**Giving Claude a way to check its own work**

Priya maintains a billing service on GitHub with no automated checks. She wants to hand Claude a backend change, close her laptop, and return to something she can trust.

A Claude Code cloud session fits: it runs on cloud infrastructure, clones her GitHub repository into an isolated virtual machine, and creates a pull request when the task is finished. To get more from it, Priya should consider adding a test suite to the repository. Tests let Claude more easily verify that it has successfully completed a task, and it can use test failures to find and fix problems without supervision.

She can also ask for tests within the task itself:

```
Use a TDD approach: write comprehensive tests first, then implement the rate limiting logic to pass them.
```

TDD means test-driven development: tests define the expected behavior before the code is written.